**Command to package a skill? And can I choose where the file lands?**

Yes, the destination can be set. In the skill-creator skill from Anthropic's anthropics/financial-services repository, packaging turns a finished skill folder into a distributable .skill file, and the basic command takes the path to that folder:

```bash
scripts/package_skill.py <path/to/skill-folder>
```

An output directory is optional and goes in as a second argument. This version names `./dist` as the output directory:

```bash
scripts/package_skill.py <path/to/skill-folder> ./dist
```

Both forms run an automatic validation of the skill first, and a package is created only when that validation passes.